**We run paid campaigns and I'm a bit nervous. If I use the ad skill in Canva Design Skills - Automations.app, it'll push the ads live once they're designed, won't it?**

No, it stops short of that. The skill is called canva-ad-creative, and the Claude marketplace listing from Automations.app describes it as "Design testable Canva ad concepts and placement-specific versions without launching ads." Its work is the design side: producing ad concepts in Canva that can be tested, and versions made for specific placements. Launching is expressly excluded from what canva-ad-creative does, so running the ads remains a separate step outside the skill. It is one of twelve independent Canva design workflows in the Canva Design Skills - Automations.app plugin.